Rosa works days at a print shop and studies filmmaking at night through the Delulus Productions course. She has a short film half planned and questions that jump from plot to actors to the final cut. She wants to know whether the Claude marketplace has anything made for students of her course.

It does. Delulus Director is a plugin listed at claude.com/marketplace/plugins/delulus-director, and its listing describes it as course guidance for students of the Delulus Productions filmmaking course. The listed topics are story, the Script Draft, characters, directing, performance, editing and video prompts, so her plot, actor and editing questions all fall within its stated range.

To get it, Rosa opens that marketplace page and selects "Add to Claude", which opens in a new tab.